Teammates keep pasting links to their claude.ai pages into tickets that Jonas works through with Claude Code. He wants to be asked before Claude reads one, so unrelated dashboards don't pull the session off course. He still wants Claude to publish his own pages.

These pages are Claude Code artifacts, live web pages published from a session to claude.ai. Adding `Artifact` to `permissions.deny` is the wrong tool here, because it turns artifacts off for his sessions. To restrict artifact reads instead, he adds a `WebFetch(domain:claude.ai)` permission rule to `deny` or `ask`. Jonas wants a prompt rather than a block, so he picks `ask`:

```json
{
  "permissions": {
    "ask": ["WebFetch(domain:claude.ai)"]
  }
}
```

Placing the same rule under `deny` blocks those reads instead.